"Request failed" is all that the internal dashboard of a used-textbook exchange shows when a membership change in its Claude Console organization goes wrong. The developer wants messages that tell staff what to fix.

Membership changes are sensitive actions in the Admin API, and their failures carry a code in the response's `error.details.error_code`. Two codes map to clear advice:

| Status | Code | Message for staff |
| --- | --- | --- |
| 403 | `api_key_sensitive_actions_disabled` | An API key was sent. Use an access token and unset `ANTHROPIC_API_KEY`. |
| 400 | `cannot_remove_last_rbac_role` | This would leave the organization without an admin. Make someone else an admin first. |

The dashboard should also allow for an absent code. A 400 on a request about an admin can arrive without one, and then the credential and the sending address are the first things to check.